**Refactoring notes: splitting a Java tool loop into "when" and "what"**

A manual tool loop in the Anthropic Java SDK answers two separate questions: when to continue, and what to send back. Moving each into its own method makes both easy to read. The types below come from `com.anthropic.models.beta.messages`.

The first method decides whether Claude is waiting on tools:

```java
private static boolean wantsTools(BetaMessage response) {
    return response.stopReason().map(BetaStopReason.TOOL_USE::equals).orElse(false);
}
```

It belongs in a `while` condition, not an `if`. After Claude receives tool results it can ask for more tools, so one round may leave the request unfinished. The `orElse(false)` ends the loop when no stop reason is present.

The second method answers every tool call in a response with a single stream pipeline:

```java
private static List<BetaContentBlockParam> answerAll(BetaMessage response) {
    return response.content().stream()
        .flatMap(contentBlock -> contentBlock.toolUse().stream())
        .map(toolUseBlock -> BetaContentBlockParam.ofToolResult(BetaToolResultBlockParam.builder()
            .toolUseId(toolUseBlock.id())
            .contentAsJson(callTool(toolUseBlock))
            .build()))
        .toList();
}
```

`callTool` is the application's own dispatcher, which runs the requested tool and returns its result object. For a builder configured with `Model.CLAUDE_OPUS_5_6` and a tool class, the loop is now short:

```java
BetaMessage response = client.beta().messages().create(createParamsBuilder.build());
while (wantsTools(response)) {
    createParamsBuilder
        .addMessage(response)
        .addUserMessageOfContentBlockParams(answerAll(response));
    response = client.beta().messages().create(createParamsBuilder.build());
}
```

The split also shows whether the loop is worth keeping. Its value is custom control over how tools execute, and that control lives in `callTool` and `answerAll`. If those methods only run the tool and return its output, the SDK's tool runner is the alternative: it runs the tools and sends their results without hand-written looping code.